If your organization uses Claude Platform on AWS and wants to register an OpenTelemetry collector, the request does not go to `api.anthropic.com`. It goes to a host that includes your AWS region, followed by the same path the Claude API uses for telemetry destinations. Sending a POST to the address below performs Create a Telemetry Destination on that platform, where `$AWS_REGION` stands for the region and the host is `aws-external-anthropic.$AWS_REGION.api.aws`:

```
https://aws-external-anthropic.$AWS_REGION.api.aws/v1/organizations/telemetry_destinations
```